**Q: Netomi's real-time site adaptation: how fast, how expensive?**

Anthropic's customer story on Netomi gives two headline figures. For speed, it reports sub-second adaptation of the digital experience to each customer's activity as they browse. For cost, it reports that adapting a full website in real time costs less than 10% of what it would cost to run every interaction through a frontier model live. The cost figure is relative, measured against that live frontier-model approach. Both figures describe ADX Studio, Netomi's Agentic Digital Experience product, which adapts a brand's whole site to each visitor.